**Four options, short labels**

Four is the largest number of options that Claude can put on a single clarifying question when it uses the Claude Agent SDK's question tool, and each option is labeled with a short string. A branding assistant can therefore present up to four color palettes in one question, but not a fifth. Designs that call for richer answers than a short labeled choice are better served by a custom tool with its own input schema. The tool that carries these limits is `AskUserQuestion`, shown in Anthropic's TypeScript HTML previews demo.